Reviewing a junior colleague's valuation of a logistics firm, a private equity principal asks where each assumption came from and whether it rests on market evidence. The DCF (discounted cash flow) command in the financial-analysis plugin of Anthropic's anthropics/financial-services repository ties assumptions to peers by mapping outputs from comps, the analysis of comparable public companies, to DCF inputs. EV is enterprise value, EBITDA is earnings before interest, taxes, depreciation and amortization, and P/E is price to earnings.

| Comps Output | DCF Input |
|---|---|
| Peer median EV/EBITDA | Terminal exit multiple range |
| Peer 25th-75th EV/EBITDA | Sensitivity analysis range |
| Peer median growth rate | Benchmark for revenue assumptions |
| Peer median EBITDA margin | Target margin in terminal year |
| Peer median P/E | Cross-check implied P/E from DCF |

With this table, the principal can trace the exit multiple, revenue growth and final-year margin back to a peer statistic.